**Q: So the claude-for-legal vendor review skill never swaps out an entire clause, right?**

Not quite. Anthropic's vendor-agreement-review skill in the claude-for-legal repository permits whole-clause replacement in one situation: the counterparty's version is so far from the team's position that surgical edits would be harder to read than a fresh draft. When that happens, the transmittal (the note accompanying the redlines) should say openly that the clause was replaced and why. The skill's sample wording is: "We've replaced §8.2 rather than marking it up because the changes were extensive. Happy to walk you through the delta." Outside that case, the skill directs Claude toward smaller edits.